**Q: How do I switch on Claude Approvals? And I figured the observe mode is a free dry run, correct?**

Claude Approvals, the Claude Ship check that tests GitHub pull requests against your approval policy, is started by a policy file in the repository. Observe mode is the right place to begin: the **Claude Approvals** check reports what your policy would decide, and it normally doesn't block merges. It isn't free, though. Observe mode is billed, and Approvals charges your organization's usage credits for classifier runs and for the Code Reviews that a policy asks for. Set it up last, after Code Review and PR Steward. Claude Approvals is in public beta on Team and Enterprise plans.